A university's platform administrator, Tunde, has inherited a spending dashboard and has to give it credentials. He is unsure which key it needs and how the key travels with the request.

The dashboard reads from `GET /v1/organizations/analytics/cost_report`, the legacy Claude Enterprise report of cost over time. Two conditions must hold: the organization is on a Claude Enterprise plan, and the API key has the `read:analytics` scope. The request carries the key as a bearer token in the `Authorization` header, written `Authorization: Bearer $ANTHROPIC_API_KEY`:

```bash
curl -G https://api.anthropic.com/v1/organizations/analytics/cost_report \
    -H 'anthropic-version: 2026-10-21' \
    -H "Authorization: Bearer $ANTHROPIC_API_KEY" \
    -d 'starting_at=2026-09-01T00:00:00Z'
```

Tunde stores the key in the `ANTHROPIC_API_KEY` environment variable and keeps the double quotes so that the shell expands it. For a new dashboard, `GET /v1/organizations/analytics/cost` in the Usage and Cost Analytics API is the endpoint to use.